To learn whether history edits cost a conversation its earlier reasoning on a Claude model with preserved thinking, such as Claude Fable 5.2, resend the conversation with enforcement on. Include `system`, `tools` and every message, leaving the thinking blocks exactly as they were. A beta header and one explicit field make this the `drop_block` measurement request of the Claude Messages API:

```http
POST /v1/messages
anthropic-beta: thinking-binding-controls-2026-08-01

{"model": "<the target model>",
 "max_tokens": 4096,
 "thinking": {"type": "adaptive",
              "block_binding": {"prefix_mismatch_behavior": "drop_block"}},
 "system": ...,
 "tools": [...],
 "messages": [ ...complete history, thinking blocks verbatim... ]}
```